**If I don't name a model in the Claude Code GitHub Action, it just uses whatever the newest Claude Code release defaults to, right?**

You can't count on that. With no `--model` argument, Claude Code falls back to the default model for two things together: your account type and the Claude Code version that the action installs. The installed version can be older than the latest release, so its default is the one that applies to your workflow.

To decide the model yourself, add `--model` to `claude_args`, the input that passes CLI arguments to Claude Code:

```yaml
- uses: anthropics/claude-code-action@v1
  with:
    claude_args: "--model claude-sonnet-5"
```

With this setting the step runs on `claude-sonnet-5`.